# The Claude Code mods API: what a hook can call

A Claude Code mod is built from hooks, which are JavaScript functions attached to events. The event determines when a hook runs. What the hook can do once it is running comes from the mods API, the set of methods a mod calls to act. Through it a mod adds commands and tools, calls a model, runs work on a timer between events, messages other sessions, and reaches the file system, processes and the network.

Every hook is handed the API as its first argument, `$`. The methods are grouped in namespaces: `$.ui`, `$.fs`, `$.command`, `$.tool` and `$.http` are examples.

Two of those namespaces extend the session itself. `$.command` adds a command, which the user runs, and `$.tool` adds a tool, which Claude calls. Both kinds of registration belong in a `session.start` hook. Claude Code waits for that hook before the first prompt, so anything registered there can be used from the first turn.

This hook uses `$` to give Claude a ticket lookup tool:

```javascript
on('session.start', async ($, e, next) => {
  await $.tool.register({
    name: 'ticket',
    description: 'Look up a ticket by its id and return its title and status',
    inputSchema: { type: 'object', properties: { id: { type: 'string' } }, required: ['id'] },
  })
  return next(e)
})
```

The three fields have separate jobs. `name` identifies the tool, `description` is the text from which Claude decides when to call it, and `inputSchema` is a JSON Schema for the arguments Claude has to send, here one required string named `id`.